No base charge applies to Claude Approvals, yet an approval policy can still cost money in two ways. Its classifiers are billed by the tokens they consume, and relying on Claude's review sets off a billed Code Review, including in observe mode, when decisions are posted but nothing is approved. For Code Review and PR Steward, admins can cap spending. Anthropic's sizing advice is to set those caps first and pilot on a few repos, since billing for Claude Ship follows usage.